Store-and-replay is the handling for a small, fixed `tools` array under preserved thinking on the Claude API. Assemble every entry before the first request, set `defer_loading: true` on tools that may not be ready, keep the array exactly as sent, and resend it each turn with no entry edited. Models such as Claude Fable 5.2 and Sonnet 5.5 check replayed `thinking` blocks against the tool set that produced them. At least one tool stays non-deferred, and when the tool search tool is in the request, unavailable tools stay out of `tools` instead.